Dmitri administers Linux servers and runs Claude Code on a remote machine over SSH, from the foot terminal on his desktop. He wants to press Shift+Enter in the prompt and use shortcuts that combine Ctrl and Shift, and he is unsure whether a remote session will support them.

Claude Code 2.1.269 improved keyboard support over SSH and in terminals it does not recognize. The deciding condition is whether the terminal answers the kitty keyboard query. Terminals that answer it now get Shift+Enter and Ctrl+Shift shortcuts. Examples of such terminals are foot and Alacritty 0.16+, meaning version 0.16 or later. Dmitri's foot terminal qualifies. A coworker on Alacritty should check that the installed version is at least 0.16.